**Q: How do Claude for Manufacturing's skills actually produce Word and Excel files, and what happens if the environment has no tool for it?**

The plugin's shared reply rules give an order of preference. A skill uses the session's Word or Excel skill where there is one, and Cowork has both. Otherwise it uses `python-docx` or `openpyxl`, but only where already installed. Skills must never install a package for this or hand-build the file's XML, because "a file Word cannot open is worse than none." With no writer available, the skill writes no file and says so in one line:

> "No Word copy this session: no Word writer available."

The document itself is already printed in the reply.